Building a request in a generic HTTP client, Omar has filled in the URL for listing the credentials in his team's Claude API vault and is now looking at an empty table of headers, unsure which names belong there.

Three optional headers are defined for the beta List Credentials endpoint, `GET /v1/vaults/{vault_id}/credentials`. The `anthropic-version` header takes a string, `anthropic-beta` takes an array of beta names, and `anthropic-workspace-id` takes a string. Anthropic's example requests for this endpoint send the first two with these values:

```
anthropic-version: 2026-10-21
anthropic-beta: managed-agents-2026-04-01
```

Omar can copy both lines into his client and add his authentication, which on the Claude API is `Authorization: Bearer` followed by his API key. Of the example requests, the one for Claude Platform on AWS also sends `anthropic-workspace-id`.